An interior designer, Camille, let Claude tidy her desktop and got neat folders for photos, documents and screenshots. The trouble is that she thinks in clients: everything for one household should sit together, whatever kind of file it is.

She doesn't have to redo the sorting by hand. In the same Claude Desktop conversation, she can tell Claude to apply her own categories in place of the defaults, and it will restructure the folders. Client, date and project phase are all workable schemes. A single folder can be reworked too. A programmer, for example, might follow up with: "Actually, split the Projects folder by language — Python projects in one folder, JavaScript in another, and everything else in misc." Camille's version would ask Claude to regroup her files by client name.